**I use the SDK thread helper. After `schema_enforcement_failed`, will it clean the broken reply out of my history?**

Don't count on it, because the helper can keep that response. On models later than Claude 5.5, a response on a Claude API message thread (beta) can in rare cases stop with `schema_enforcement_failed` when it doesn't match your schema. The fix is a fresh thread: a create request with `"thread": {"type": "create"}` whose conversation omits the bad response and finishes on your own last message.

Before creating it, inspect the helper's params. If the final item in `messages` is the `assistant` message that failed, delete it from `messages` and then create the new thread. Don't run that response's tool calls or continue the old thread.